After typing "yes" to the next proposed fold, an operations engineer at a hotel chain wonders what exactly he just approved. Under the single-agent-loop skill in Anthropic's anthropics/single-agent-loop-kit repository, his yes covers building that change and running the evals named with it, once each. It does not cover a rerun, and it does not cover keeping the change. Anything a result leads to afterwards, such as more reps or a run without a skill that turned out not to be needed, is a new spend that needs its own yes.

Claude does not stop a second time between building and running the agreed evals. It does write one line before the run starts, without waiting for an answer: what it exercised with no model, such as unit tests or an offline run, and what the paid run will be the first to exercise.